**Q: I set `userPluginMarketplacesEnabled` to false for Claude Desktop on 3P. Marketplaces are fully locked down for our developers now, yes?**

Not yet. In Claude Desktop on 3P (third-party mode), this key controls whether users can add plugin marketplaces in the app, and it leaves three gaps.

First, it does not limit Claude Code in a terminal. Second, Claude Code managed settings usually win over it without `parentSettingsBehavior: merge`, so restrict marketplaces in those managed settings too. Third, the key applies only while the app runs in third-party mode, and a user who chooses Claude.ai at sign-in can leave that mode. The `deploymentMode` key is the way to prevent users from leaving it.